**Thread error codes with their status and type**

`error_code` has five defined values for message threads, in beta on the Claude Messages API:

| `error_code` | Status | `error.type` |
| --- | --- | --- |
| `thread_not_found` | 404 | `not_found_error` |
| `thread_fingerprint_mismatch` | 400 | `invalid_request_error` |
| `thread_already_continued` | 400 | `invalid_request_error` |
| `thread_continue_in_flight` | 400 | `invalid_request_error` |
| `thread_unsupported_request` | 400 | `invalid_request_error` |

Each one is returned before the model runs. The request consumes no tokens, and both the thread and its expiry time stay as they were.